Adding or revoking a certificate authority (CA) on an MCP tunnel in Claude Enterprise is within reach of anyone who holds one particular credential, for as long as it's neither revoked nor expired. A forward proxy that intercepts TLS can read that credential, and a running install can do without it. The credential is the setup token, and the time to revoke it is right after setup passes. Revocation is an Owner's action, so ask an Owner to open the tunnel's page and revoke it under **Setup tokens**.